To keep his manifests short, Viktor put a key, a certificate authority, and TLS files into one Kubernetes object. He then realizes that renewing the certificate means handling the key too.

The pod for the self-hosted Agent Proxy (public beta), which Claude Code runners register through, needs three separate Secrets:

1. one for the Agent Proxy key
2. one for the interception certificate authority (CA)
3. one for the TLS files

With this split, Viktor can replace one without reading the others.

Access is limited as well. The proxy's user reads the Secrets through each Secret's file mode or through the pod's group, which no other workload, and no other container in the pod, may share. If Viktor adds a second container to the pod, it must not share that group. He also checks cluster add-ons such as a network plugin, because an add-on can have access to Secrets in all namespaces by default.